**An if/else with only two explanations**

A board-game publisher's agent playtests rule variants in long background jobs. When a job halts early, the developer's code checks whether the session was archived and otherwise writes "the agent gave up on this variant" in the design notes.

The job is a workflow run in Claude Managed Agents (beta), the execution of a program that the agent wrote to run many agents. A halted run's `workflow_run.status_ended` event has this `result`:

```json
{"type": "stopped"}
```

That value appears when the agent stopped the run or when the session was archived, and the event doesn't say which. Ruling out an archive doesn't settle the matter either, because client code shouldn't treat those two as the only causes. The `else` branch is therefore a guess. The design notes should record the run as stopped and leave the cause unstated.